**Q: We enabled PR Steward for Renovate this morning, but the older failing Renovate PRs are untouched. Same for a PR from `github-actions[bot]`, which we also listed. Is something broken?**

Both cases are expected behavior for Claude Code's PR Steward, which pushes fixes for failing checks.

A bot's pull request that was already open when you turned on PR Steward for that bot doesn't get an automatic start. PR Steward can start there after the bot's next push. To avoid waiting, have someone with write access comment `@claude steward`.

For `github-actions[bot]`, PR Steward doesn't start by itself even when the account is listed in `bot_authors` in `.claude/skills/steward/SKILL.md`, so those pull requests need the `@claude steward` comment. The repository's **Steward** option must be **On** or **On (including drafts)** for the comment to work.